Two individually correct model IDs can still produce a failed Claude Messages API request when one model is meant to advise the other. For example, `claude-opus-5-6` at the top level with `claude-sonnet-5-6` inside an advisor tool definition is not a supported pairing. The response is a `400 invalid_request_error`, and it identifies both models. This check belongs to the beta advisor tool, which treats the top-level `model` value as the executor that performs the work and the tool definition's `model` value as the advisor that gives guidance. Changing either field so that the two form a valid pair fixes the pairing problem.